**`BetaAnalyticsTimeBucketWidth`**

`BetaAnalyticsTimeBucketWidth` is a type in the Claude platform's beta organization Analytics API that names the width of a time bucket. It has three values, `"1d"`, `"1h"` and `"1m"`. Each value is a two-character string made of the digit 1 followed by a lowercase letter, and no other width is listed.

```
BetaAnalyticsTimeBucketWidth = "1d" or "1h" or "1m"
```